**Scenario: using usage credits for one heavy week of Research in Claude**

Dana has a paid individual Claude plan and a market report due Friday. She expects to run many sessions in Research mode, where Claude performs multiple searches and comprehensive analysis and may therefore consume tokens more quickly. Her included usage might not last, so she prepares usage credits, the pay-as-you-go option that Pro, Max, and Ultra subscribers can enable.

On Monday she goes to Settings > Usage and flips the toggle in the Usage credits section. Her account already has a payment method; had it lacked one, she would have set it up next. She configures her spending preferences, then funds the balance by clicking "Buy usage credits," choosing an amount, and clicking "Continue." The expiration date for the purchase is displayed before she confirms, and she notes it.

Her first Research sessions draw on the plan's included usage, because credits come into play for Research only once those limits are exceeded. By Thursday she has fully used an included limit, and her further Research requests are billed to usage credits at standard API rates.

With the report delivered, Dana no longer wants to spend beyond her subscription. She returns to Settings > Usage and disables usage credits, which she is free to do at any time. The consequence is that only her plan's included usage is available from then on, so reaching a limit blocks her until it resets.